A report total for a code like `CC-2075` is the last link in a chain. The total exists because your system assigned that value to claude.ai projects through the Admin API. Your system could do so because an organization owner had already defined the category, `cost_code`, under **Organization settings** at https://claude.ai/admin-settings/tags. This division between owner, integration and report is how Claude Enterprise project tags (beta) operate, and the owner-defined categories are called tag keys.